A contractor named Olek messages the team lead: Claude can't book rooms on his laptop, though it works for everyone else. The lead suspects that he forgot to supply his key and wants a quick check that doesn't involve reading any code.

Claude Code has a command for this. The team's MCP server, which gives Claude the booking tools, is shared through `.mcp.json`, and that file refers to the API key only by name, as `${ROOMS_API_KEY}`. The lead asks Olek to run this in his terminal:

```bash
claude mcp list
```

If he hasn't set the environment variable that the file references, the output shows this warning:

```plaintext
Missing environment variables: ROOMS_API_KEY
```

Without the variable, the server receives the text `${ROOMS_API_KEY}` instead of an API key. Olek fixes it by running `export ROOMS_API_KEY=YOUR_KEY` with his personal key and then starting `claude`.